**Q: I'm writing a validator for skill URIs served over MCP. What rules apply to each segment of the skill path?**

SEP-2640, the Model Context Protocol (MCP) Skills Extension proposal (created 2026-04-23, status Final), sets rules by position within `<skill-path>` in `skill://<skill-path>/<file-path>`:

- The final segment is the skill's `name` and MUST satisfy the Agent Skills specification's naming rules.
- The first segment occupies the URI's authority component and SHOULD be a valid `reg-name` per RFC 3986.
- Any other prefix segments SHOULD be valid URI path segments.

Prefix segments, the server-chosen ones that precede the name, face no further constraints. For `acme/billing/refunds`, check `acme` as a `reg-name`, `billing` as a path segment and `refunds` against the naming rules. SEP-2640 is a historical record, so confirm these against the current MCP specification.